**The agent keeps guessing what time it is for my user**

*New to this. My app only finds out where the user is after the Claude Managed Agents session already exists. How do I pass that along from Python?*

Send a `system.message` event, which adds system-level context to a session that is already under way. The Python SDK call takes the session ID and an `events` list:

```python
client.beta.sessions.events.send(
    session.id,
    events=[
        {
            "type": "system.message",
            "content": [
                {"type": "text", "text": "The user's current timezone is America/New_York."},
            ],
        },
    ],
)
```

The timezone then applies to the accompanying turn and every turn after it. The agent's primary model has to support the event. A standalone send like this one is also rejected while the session is idle with `stop_reason: requires_action`, until the pending tool events are resolved.